**Q: I regenerated our organization's invite link yesterday, assuming the old one in our onboarding notes would keep working alongside it. Does it, and is the change logged anywhere?**

The old link no longer works, because regenerating an organization invite link invalidates the previous link. Replace it in your notes with the new one.

The change is logged in the Compliance API's activity feed as `org_invite_link_regenerated`. Two related types cover the link's other changes: `org_invite_link_generated` when an invite link is generated and `org_invite_link_disabled` when it is disabled. This request lists all three:

```http
GET /v1/compliance/activities?activity_types[]=org_invite_link_generated&activity_types[]=org_invite_link_regenerated&activity_types[]=org_invite_link_disabled
```